**Q: Built-in check for browser upload paths in the Anthropic TypeScript SDK, or write my own?**

There is a built-in one. `BetaNodeFilePolicy` is the `filePolicy` that the SDK ships for the browser toolset (`browser_toolset_20260801`); a `filePolicy` is the check run on `file_upload` before the call reaches your driver. It has its own import path:

```ts
import { BetaNodeFilePolicy } from '@anthropic-ai/sdk/helpers/beta/toolsets/node';
```

One condition matters when the browser runs in a container. The policy judges paths on the machine that runs the SDK, not where the browser runs. Mount the upload roots at the same path in the browser's container: if you list `/task/uploads` in `uploadRoots`, the container needs that directory at `/task/uploads` too.